**Q: Claude Enterprise spend limit alerts for admins: what thresholds?**

Admins are notified at 75% and at 90% of an organization spend limit. In Anthropic's announcement, the 90% alert is shown in Admin Notifications, on the Updates tab, as a notice about approaching the spend limit, with Dismiss and Manage options. The admin thresholds differ from the ones for users: users of Claude Enterprise are notified in the app at 75% and 95%. Spend alerts are part of the new analytics and cost controls for Claude Enterprise, and admins who handle many groups can script spend limits with the Admin API.